**Reaching Claude from Brazil, Chile and other South American countries**

If a person is based in Brazil, Chile, Argentina, Uruguay or Paraguay, they are somewhere Anthropic offers its assistant. The same holds for anyone in Peru, Bolivia, Ecuador, Colombia, Suriname or Guyana. Each of these South American countries can be confirmed in the Claude Help Center article "Where can I access Claude?", which lists where Claude is accessible.